**Does a truncated answer count as a runner failure?**

*I expected the streaming tool runner (Claude API, Python SDK) to raise something or retry when the closing text answer gets cut short. Should my restart logic cover that case?*

No exception is involved. In the beta Python tool runner, created with `client.beta.messages.tool_runner(...)` and `stream=True`, a truncated text answer is simply the final message. You receive it from `stream.get_final_message()` like any other turn.

The `ValueError` that calls for restarting with a new runner comes from tool input that cannot be parsed, which is a separate situation. If you mirror history, append the shortened message as the assistant turn and check its `stop_reason`. On anything other than `tool_use` or `pause_turn`, stop, and do not call `runner.generate_tool_call_response()`, since that method executes the tools.